A software architect is designing an agent system in which some jobs are trivial and others need careful planning, and he doesn't want one heavy process for both. Zendesk, which chose Claude Sonnet 4.6 for its custom agents, was building a router at the time of Anthropic's case study to send each task to the right place. Simple requests, like working out what a customer is asking for, take one call to Sonnet. Harder ones go through a longer process in which the agent plans its steps before acting. After each run, the agent reviews its own work and saves what it learned as a skill that it can use next time. The router was described as under construction, not as a finished feature.